**Q: My Python script calls the Messages API and needs a private MCP server. Someone pointed me at the Tunnels page in claude.ai settings. Right place?**

No, that page belongs to a different kind of tunnel. The one managed in claude.ai is the Claude Enterprise MCP tunnel, which lets your organization's members use a private Model Context Protocol (MCP) server as a custom connector in claude.ai.

Requests from the Messages API need a separate MCP tunnel on Claude Platform, and so do Claude Managed Agents. If the same server has to work both for people in claude.ai and for your script, plan on setting up one tunnel of each kind.